A Claude skill managed with the Anthropic Terraform provider can carry a label, such as "House SQL style", that fits on one line and runs to no more than 255 characters. Without one, the skill takes the `name` written in its `SKILL.md`. Editing the label later is destructive, since the skill gets replaced and all its published versions are deleted. On the `anthropic_skill` resource, this label is the optional `display_name` argument.